`tests.json` and `progress.txt` form an example state-tracking pair for long-running Claude agents. The JSON file holds a `tests` array plus summary counts:

```json
{
  "tests": [
    { "id": 1, "name": "authentication_flow", "status": "passing" },
    { "id": 2, "name": "user_management", "status": "failing" },
    { "id": 3, "name": "api_endpoints", "status": "not_started" }
  ],
  "total": 200,
  "passing": 150,
  "failing": 25,
  "not_started": 25
}
```

Statuses shown are `passing`, `failing` and `not_started`. The text file lists the session's work, the next step, and notes such as not removing tests.